You changed a variable on an Anthropic-hosted cloud environment, but a running Claude Code cloud session still uses the old value. That is expected, whether the change was an edit, an addition, or a removal. Two fixes work right away: open a new session, or have Claude put the value on the command it runs, as in `LOG_LEVEL=trace npm test`. Otherwise the session picks up changes only when its VM is restored, meaning you message it after an idle pause, or rebuilt, meaning you reopen it after the paused VM was reclaimed.